**Manual mode: the operator's checklist**

Manual mode for an MCP tunnel (research preview on Claude Platform) means programmatic access is skipped and a person supplies the credentials. After creating the tunnel in the Claude Console, the operator opens its detail page and clicks the eye icon next to **Token** to reveal the tunnel token, which must be treated as a secret. The operator then generates a CA certificate and registers it on the tunnel. Finally, the token and the server certificate go to the tunnel stack, the software running in the private network, as secrets.